Automating 80% of the work that a law firm previously did by hand is the result Anthropic's case study attaches to the first 90 days after a firm joins Eve Legal, the Claude-based platform for plaintiff-side practices. No new firm goes through that period alone. Each one is guided by a dedicated group at Eve called the AI outcomes team.